**Claude Code access and Cowork tasks in HIPAA organizations**

Claude Code access is required for a member of a HIPAA organization to add an SSH machine for Claude Science. Granting it has a side effect for members who don't have it yet. Afterwards, their computers can, by default, permanently delete Cowork tasks that have been inactive for more than 30 days. An Owner should therefore ask those members to copy any work they need out of their Cowork task folders before giving them access.